Does the application need prompts or resources from its Model Context Protocol (MCP) server, run that server locally, or want closer control of the connection? A yes to any of these leads to the MCP helpers in the Anthropic TypeScript SDK, beta functions that convert MCP types to Claude API types. If the answers are all no, and the server is remote, reachable by URL and used only for tools, the Claude API's `mcp_servers` parameter fits, since it lets Claude connect to the server directly.